Suppose an attestation was `cleared`, and you are converting that Anthropic Compliance API Security posture activity to Open Cybersecurity Schema Framework (OCSF) 1.6.0. Its class is `3004` and its `activity_id` is `4`, so 3004 times 100 plus 4 makes `300404`. The same sum yields `300401` when the action is `attested`, `300403` when it is `changed` or `renewed`, `300411` when it is `lapsed`, and `300499` for other actions. Your pipeline computes `class_uid * 100 + activity_id` for each Security posture event and stores the result as `type_uid`.